Priya manages laptops for an engineering department, and her company wants Claude Code sessions on those machines driven only from the terminal where they started. Asking developers to avoid one command hasn't worked, since there are several ways to switch the connection on.

The Claude Code setting `disableRemoteControl` closes all of them at once. It is a Boolean that defaults to `false`. With `true`, Claude Code turns off its Remote Control feature and refuses four things: the `claude remote-control` command, the `--remote-control` flag, auto-start, and the in-session toggle.

```json
{
  "disableRemoteControl": true
}
```

The key is valid in any settings file: user, project, local or managed. Priya puts it in managed settings, the ones an organization deploys, which gives her per-device MDM enforcement. Desktop SSH sessions can still connect, because Claude Code then reads the remote machine's settings.